**Which Claude platform features carry the "qualified" ZDR rating?**

*I'm fairly new here. A couple of features get a qualified yes for zero data retention. Which ones, and what's the catch?*

Two platform features in the Claude Messages API are rated "Yes (qualified)" under Legacy ZDR and Enterprise Frontier Safeguards ZDR (beta). The rating means that your prompts and Claude's outputs aren't stored, but a bounded technical artifact is kept briefly.

Structured outputs cache the JSON schema for up to 24 hours since last use. The feature is HIPAA eligible, but protected health information (PHI) must not appear in schema definitions.

Cache diagnostics (`diagnostics` on `/v1/messages`) briefly keeps a fingerprint of cryptographic hashes and token-count estimates to compare against the next request. It is not HIPAA eligible.